A conversation survives when its session is taken off the list in Claude Code, and `claude --resume` still shows it. Release 2.1.323 adjusted the messages to make that clear, describing the action as removal from the list and not as deletion. The new phrasing appears in the agents view and in the `claude rm` command, whose help mentions both the kept conversation and the resume listing.